**Q: My Claude Managed Agents agent learned our naming conventions yesterday, and today it has no idea about them. Is this a bug?**

It is the default behavior. A Managed Agents session begins with a fresh context, and whatever state the agent accumulated disappears once that session ends. Nothing from yesterday's session carries into today's on its own.

The feature meant for this is the memory store, currently in beta. A memory store is a persistent collection of text documents that you attach to sessions so the agent can bring information from one session to the next. Typical contents are user preferences, project conventions like your naming rules, mistakes the agent made earlier, and context about the domain it works in.